**Mid-conversation system messages versus direct edits**

Appending `{"role": "system"}` to `messages` is the preferred way to change instructions or tools during a cached Claude API conversation, on models that support this mid-conversation system message. The original tools and top-level system prompt stay exactly as first sent, so the cached prefix keeps matching. Editing them directly invalidates the prompt cache from that level on, following the order `tools`, `system`, `messages`. Claude Sonnet 5 does not offer mid-conversation system messages. With an unsupported model, you can migrate to one that supports them, or otherwise edit directly and accept the invalidation.